An office manager at a dental practice needs a slide deck for the staff meeting, a spreadsheet of supply costs and a poster for the waiting room. She has never written code and doesn't want to learn three design programs this week.

Genspark is built for her kind of work. It is an AI workspace for non-technical knowledge workers in which one prompt produces slides, spreadsheets, documents, design posters or websites. She describes what she wants in ordinary words, and the product makes it.

A single prompt can cover such different outputs because Genspark is built around a component called the Super Agent. The Super Agent uses Claude, Anthropic's model, to coordinate more than 150 specialized tools in response to whatever a user asks for. She states the request, and Claude coordinates the tools that fulfill it.